**Which path fixes a wrong MCP tunnel domain or ID?**

Before you roll out a fixed domain or ID on a Claude Enterprise MCP tunnel, find out where the server certificate came from. If you supplied it, use the own-server-certificate steps and ignore the others. If the setup component issued it, use the setup-issued-certificate steps alone. Whichever set applies, a tool call through the tunnel is the test that follows. For research preview tunnels in claude.ai, releases earlier than 3.0.0 aren't covered by either path.